Background simulation jobs keep vanishing at a robotics startup. Its agent launches a physics run, replies that the job has started, and goes quiet. An engineer returns ten minutes later to find the process gone. This began when the Kubernetes cluster moved past release 0.15.0.

A default changed in self-hosted Claude Managed Agents. In releases after 0.15.0 on Kubernetes, an idle sandbox ends after about 5 minutes, and the processes inside it end too. The old default was 30 minutes. A deployment whose agents leave processes running restores that behavior with `sandbox.idleTimeout`:

```yaml
sandbox:
  idleTimeout: 30m
```

The value belongs in every sandbox values file (such as `cma-values.yaml`), so a startup with separate files for staging and production edits both. A team that is still on 0.15.0 or earlier makes this change as part of its upgrade.